**Q: We just added Claude to a new Slack channel. Should I review everything it does, or is that overkill? My manager wants it running hands-off from day one.**

Review everything at first, then loosen up. With Claude Tag, trust is something you calibrate over time. In a new channel, check everything Claude produces. As its output holds up under review, widen the set of tasks it closes on its own, meaning tasks that end when an objective check passes, such as "Done when CI is green."

Decisions follow the same path. Once you've seen and verified Claude's output over several tasks, you can let it make more decisions without checking in with you first. Anything that must still come back to a person needs an enforced control too, such as branch protection for merges.